# Code review: a Claude Code managed settings change that solves the wrong problem

**Change description:** "Developers come back from a break, the prompt cache has expired, and Claude Code's next reply is slow. This change sets our organization's caching policy."

**Proposed `managed-settings.json`:**

```json
{
  "env": {
    "DISABLE_PROMPT_CACHING": "1"
  }
}
```

**Comment 1, on syntax.** The file is well formed. This is exactly how managed settings disable Claude Code prompt caching for an organization: `DISABLE_PROMPT_CACHING` is nested under `env`, and the value is `"1"`, written as a string.

**Comment 2, on intent.** The setting doesn't match the description. Prompt caching lets the API reuse context it has already processed, and the slow reply after a break happens because an expired cache has to be rebuilt. Disabling caching would make the API reprocess the full history on every turn, which removes the speed and cost benefit for everyone, on all models.

**Comment 3, requested change.** Remove `DISABLE_PROMPT_CACHING`. An organization that wants to decide how long the cache lasts sets `CLAUDE_CODE_PROMPT_CACHE_TTL`, also inside the `env` block of managed settings. It applies to the cache of the main conversation.

**Comment 4, checking the result.** In Claude Code v2.1.251 or later, `/usage` shows a `Prompt cache (main)` line after the main conversation's first response, with the hit ratio, miss count, and whether the cache is warm. For the organization as a whole, the OpenTelemetry exporter reports cache read and creation tokens per user and session.

**Comment 5, suggested reading.** For the reasoning behind how Claude Code's compaction, plan mode, and deferred tool loading were designed, see "Lessons from building Claude Code: Prompt caching is everything" on the claude.com blog.

**Verdict:** changes requested.